# Decision guide: what to expect from your platform and bucket

Teams adopting Enterprise Frontier Safeguards (EFS), a beta offering, must supply their own bucket for Sealed Safety Data: prompts, responses, and model reasoning that Anthropic encrypts in its own format. Two choices shape what to plan for, and only one of them changes the answer.

## Does the platform change how long the data is retained?

It doesn't change the limit. The retention period is the limited number of days that Sealed Safety Data stays in your bucket after you send the request.

- If you use Claude Platform, the period is up to 28 days.
- If you use Claude Models on Google Cloud (Anthropic managed), it's also up to 28 days.
- If you use Claude Platform on AWS, it's up to 28 days after the request is sent, matching the other two.

Retention length therefore gives no reason to prefer one of these platforms over another.

## Does the bucket type change how data is cleaned up?

It does, because a different mechanism performs the deletion.

**Your bucket is in Google Cloud Storage.** Look to the bucket itself. Its own lifecycle rules delete each Sealed Safety Data object after the object is 28 days old, then permanently remove it at least a day later.

**Your bucket is in Amazon S3 and your workspace is on Claude Platform.** Plan no cleanup work, since there's none for you to set up. Anthropic deletes an object from the bucket once everything in it is past the retention period. Allow for one exception: old versions and some objects stay longer than that.